While setting up a trip itinerary builder in Go, a developer wants Claude Sonnet 5.6 to reason about train connections before it answers, and is looking for the switch that turns reasoning on.

No switch is needed. On Claude Opus 5.6, Claude Sonnet 5.6 and Claude Opus 5.5, thinking (Claude's internal reasoning before the answer) is always on. With the Anthropic Go SDK, the `Thinking` field of `anthropic.MessageNewParams` can be left out:

```go
params := anthropic.MessageNewParams{
    Model:     "claude-sonnet-5-6",
    MaxTokens: 16000,
    Messages: []anthropic.MessageParam{
        anthropic.NewUserMessage(anthropic.NewTextBlock("Plan Lyon to Vienna by rail.")),
    },
}
```

On those three models this is equivalent to sending the adaptive union, `anthropic.ThinkingConfigParamUnion{OfAdaptive: &adaptive}`, where `adaptive` is an `anthropic.ThinkingConfigAdaptiveParam` and Claude decides how much to think. Thinking text is omitted by default on them, so an app that wants to show it sends that union with `Display: anthropic.ThinkingConfigAdaptiveDisplaySummarized`.